A coding assistant used to have its history summarized through threshold compaction. The team now wants a "condense now" button, and a developer assumes that the old history-handling code will carry over: append whatever comes back and resend everything.

The button calls for on-demand compaction, a Claude API beta (header `compact-2026-09-04`) triggered by `"compaction": {"type": "summarize"}`. Its rules are the reverse of those the team knows. With threshold compaction, the block sits after the messages it summarizes, and the API discards those messages itself. With on-demand compaction, the `compaction` block goes at the start of `messages`, and deleting the summarized messages is the application's job.

Reusing the append logic would leave summarized messages in front of the block, which returns a 400 error, `compaction_block_misplaced`. The new code must replace the messages that it sent with the returned assistant message.